Model generation is a finding worth recording in a code-based cost profile of a Claude API application. The check compares the model in use with the current model in the same tier. If the application is a generation or two behind, moving up counts as a cost lever. The same part of the profile asks whether the model choice or the `effort` level was ever swept against an eval, meaning tried at different values and scored on the project's evaluation.